**I want to print "Now starting: (phase name)" for a Claude Managed Agents workflow run, but the event seems to have only IDs. How do I get the name?**

Look it up in the run's creation event. `workflow_run.phase_started` carries `workflow_run_id` and `workflow_run_phase_id`, and it has no name field. Today, `workflow_run_phase_id` is always the `id` of an entry in the `phases` list sent on `workflow_run.created`, where each declared phase of the dynamic workflow has an `id`, a `name` and a `description`.

Build a map from `id` to `name` per run when `workflow_run.created` arrives. If a lookup finds nothing, print the id instead. That fallback matters because this beta API doesn't promise that every started phase appears in `phases`.